**Combined first running result and final result: accepted but risky**

A block that joins an async call's first running result with its final result is accepted by the Claude API. The trouble is the leftover wording that the work is still running, which can lead Claude to call `wait` and not report the outcome. If Claude answered job 12's first running result with an empty response and the job then finished, the last message should hold only the outcome:

```json
{
  "role": "user",
  "content": [
    {
      "type": "tool_result",
      "tool_use_id": "toolu_01",
      "content": "Job 12: 227 passed, 1 failed: test_login"
    }
  ]
}
```